# Worked example: a bash script that prints Claude's answer and token counts

Suppose you want a shell script that asks `claude-opus-5-6` one question through the Claude Messages API, prints the reply, and reports how many tokens the call used. It needs cURL for the request and `jq`, a JSON processor, for reading the result.

```bash
export ANTHROPIC_API_KEY="your-api-key"

response=$(curl -s https://api.anthropic.com/v1/messages \
  -H "Content-Type: application/json" \
  -H "x-api-key: $ANTHROPIC_API_KEY" \
  -H "anthropic-version: 2026-10-21" \
  -d '{"model":"claude-opus-5-6","max_tokens":16000,"messages":[{"role":"user","content":"What is the capital of France?"}]}')

echo "$response" | jq -r 'first(.content[] | select(.type == "text")).text'

input_tokens=$(echo "$response" | jq -r '.usage.input_tokens')
output_tokens=$(echo "$response" | jq -r '.usage.output_tokens')
echo "input: $input_tokens, output: $output_tokens"
```

The `export` line places the API key in `ANTHROPIC_API_KEY`, and the `x-api-key` header carries it to the API.

Inside the `-d` argument, the body has the three parts of a basic request. `model` is `claude-opus-5-6`, `max_tokens` is 16000, and `messages` is an array with one role/content object for the user's question.

Wrapping the call in `response=$(curl -s ...)` saves the JSON once, so several `jq` commands can read from that single reply. The first of them walks the `content` blocks, takes the earliest one whose `type` equals `"text"`, and prints its `text`. Adding `-r` makes the answer appear without surrounding JSON quotes.

Token counts sit in the `usage` object. `usage.input_tokens` gives the input count and `usage.output_tokens` gives the output count, and the last line prints both.